**So here's an odd one. `"tools": []` in my session override works for one of my Claude Managed Agents agents and gets a 400 for another. What could differ between them?**

Check whether the failing agent has skills. In Claude Managed Agents (beta), skills depend on the `read` tool, so an `agent_with_overrides` object that clears `tools` is rejected with a 400 whenever the session's effective `skills` is non-empty. With no skills in effect, both `null` and an empty array clear `tools`.

"Effective" means the value the session ends up with, and an omitted `skills` field is inherited from the agent. Since `skills` can always be cleared, you can empty both fields in one request, as in this Python call:

```python
session = client.beta.sessions.create(
    agent={
        "type": "agent_with_overrides",
        "id": agent.id,
        "skills": [],
        "tools": [],
    },
    environment_id=environment.id,
)
```